# Code review: a request template that wipes an agent's configuration

A pull request adds a script that tags agents in Claude Managed Agents (beta) with an owning team. It posts this JSON body to Update Agent, `POST /v1/agents/{agent_id}`:

```json
{
  "tools": [],
  "skills": [],
  "multiagent": null,
  "metadata": {"team": "support"}
}
```

**On `tools`:** The author meant the empty array as "no change", but this endpoint reads an empty array or null as an instruction to clear the tools. The field is a full replacement that takes agent toolset, MCP toolset and custom tool configurations, up to 256 tools across all toolsets. Please delete the line.

**On `skills` and `multiagent`:** These have the same problem. An empty array or null removes the agent's skills, and null clears the multiagent orchestration configuration. Filling in a partial value would not help, because both fields replace what is stored instead of merging with it. The same holds for `mcp_servers` and `execution_identity`, should anyone add them to the template later.

**On `metadata`:** This line is correct. Metadata is applied as a patch, so giving `team` a string value upserts that key, which means it is created if missing and overwritten if present. Other keys are untouched. The commit message mentions retiring an old `owner` key, and leaving it out will not remove it. Set it to null explicitly. Keep the storage limits in mind too: 16 keys, each key up to 64 characters, each value up to 512 characters.

**Suggested body:**

```json
{
  "metadata": {"team": "support", "owner": null}
}
```